A developer evaluating Claude for a fitness-coaching app has been handed an Amazon Bedrock API key and is using Anthropic's Python SDK, installed with its Bedrock support:

```bash
pip install -U "anthropic[bedrock]"
```

The first idea is to wrap the client and attach an authorization header manually. That wrapper is unnecessary. The key is a bearer token, a credential that replaces AWS request signing, and with the SDK it is supplied through the `AWS_BEARER_TOKEN_BEDROCK` environment variable:

```bash
export AWS_BEARER_TOKEN_BEDROCK="your-token"
```

Setting this variable is the SDK method for sending a bearer token to Claude in Amazon Bedrock on the `bedrock-mantle` endpoint. Placing the token in a header is the method for direct HTTP requests. The IAM identity behind the token still needs the `bedrock-mantle:CallWithBearerToken` and `bedrock-mantle:CreateInference` permissions.